**Q: Where do I control whether people's old Claude Desktop work gets carried over when we move to the admin console? I set something last week, before importing our config file.**

In the Enterprise Admin Console, go to **Organization settings > Desktop 3P > Capabilities** and look under **Claude.ai data import** for **Automatically import earlier third-party sessions**. On migrates users' earlier work, and off skips the migration. Which position it starts in depends on your inference provider, so don't assume a default.

Look at it again now. A configuration file is able to switch automatic import on or off, which means your import may have overridden last week's choice. The time to check is after you click **Replace configuration** and before any users sign in.